Staring at a wide customers table, the developer of a library-cataloging assistant wonders how much of it can travel to Anthropic when she registers a library, and how much is mandatory.

She is creating Claude Platform user profiles, one per end customer, with `POST /v1/user_profiles`. The request accepts `access_type`, `name`, `metadata` and `external_user_details`. Inside `external_user_details`, the fields are `entity_type`, `country`, `reference_id`, `onboarded_at`, `account_status`, `name_hash` and `email_hash`.

Every field is optional, with one exception: an end customer who buys API access from you needs `access_type` set to `passthrough`. Libraries use her product, so she can omit `access_type` and get the default, `application`.

Two cautions cover whatever she sends. A profile must not include protected health information (PHI), because the user profiles API isn't a HIPAA-eligible service. Unknown values should be left out, because `external_user_details` values can be replaced later but not cleared.